**Could you show me the shape of a channel object from the Claude Tag API? I'm designing a table for it.**

A channel has `type` `slack_channel`, an `id` starting with `slch_`, and a `slack` object holding Slack's own `workspace_id` and `channel_id`. Its `settings` object has six keys: `enabled`, `instructions`, `model`, `environment_id`, `guest_policy` and `reply_mode`. Read with `include_inherited` set to `true`, it carries a `sources` object with the same six keys, naming where each value comes from. `created_at` and `updated_at` are timestamps. An example `settings` value:

```json
{
  "enabled": false,
  "instructions": "Be brief.",
  "model": "claude-opus-5-6",
  "environment_id": null,
  "guest_policy": { "type": "restrict" },
  "reply_mode": null
}
```

The Claude Tag API is in beta for Claude Enterprise organizations only.